**Q: We separate tenants by workspace on Claude Platform on AWS and want to copy the layout into one Google Cloud project. Same protection for uploaded files?**

No. On both platforms, the cloud provider's IAM (its access control system) decides who reaches a workspace, but the granularity differs.

On Claude Platform on AWS, an IAM policy can name a particular workspace and grant or deny access to it. On Claude Models on Google Cloud (Anthropic managed), an IAM role applies to every workspace in the Google Cloud project. Workspaces in one project therefore don't limit who can read, use or manage their resources, so your copied layout wouldn't restrict access to tenants' Files API uploads. Read Anthropic's guidance on access on cloud platforms before you rely on workspaces to separate tenants there.